Call Disposition + Notes Pipeline is a Zoom Phone integration pattern described in the partner-built Zoom plugin for Claude, in Anthropic's `knowledge-work-plugins` repository. A disposition is a label that records how a call turned out. The pattern relies on `zp-save-log-event` and `zp-notes-save-event` to capture custom dispositions and to sync them to third-party systems. It is the fourth of the eight scenarios in the plugin's Zoom Phone skill.